Diego builds an editor plugin that acts as a Model Context Protocol (MCP) client. A server asks which folders it may work in, and his first attempt replies with a bare list of path strings for the user's two open repositories.

The client's answer to a `roots/list` request is a `ListRootsResult`. It contains a `roots` array of `Root` objects, each representing a directory or file the server can operate on. For two repositories it looks like this:

```json
{
  "roots": [
    {
      "uri": "file:///home/user/repos/frontend",
      "name": "Frontend Repository"
    },
    {
      "uri": "file:///home/user/repos/backend",
      "name": "Backend Repository"
    }
  ]
}
```

One repository would be a one-item array. Diego should remember that `ListRootsResult` is deprecated as of protocol version 2026-07-28 and stays in the specification for at least twelve months.